**Q: Am I right that changing the Zoom Meeting SDK's UI controls isn't enough to meet a policy like preventing recording or screen capture?**

Yes. The Component View UI customization reference in the Zoom plugin for Claude (anthropics/knowledge-work-plugins) says that when removing controls is a compliance or policy requirement, it should be treated as "not solvable purely via SDK UI." Its example of such a requirement is "prevent recording/screen capture."

The reference's recommended answer pattern begins by asking which exact controls someone wants removed and whether the reason is UX (user experience) or compliance. For UX requests, it prefers the supported `customize` options of Component View, the npm version of the web SDK. For compliance requests, it says UI changes alone should not be treated as the solution.